**Q: Our shopping assistant takes several back-and-forth steps before it answers anything. Any practical ways to cut those down?**

Two techniques from Anthropic's guide to effective commerce agents (September 2026) reduce the number of model turns.

Load likely context up front. If a user opened the assistant from a product page, or a merchant opened it from a campaign dashboard, put that page's data in the session context. The conversation is probably about it, and answering from context costs no extra turns.

Also have the model call independent tools in parallel, for instance when searching for multiple products or querying many policy docs. Prompt it to call many tools within one turn, then return the results in one user message as an array of tool results.